**The EKS projected service-account token path**

The EKS projected-token path is an alternative way for AWS workloads to authenticate to the Claude API with Workload Identity Federation. Kubernetes natively projects an OIDC-compatible service-account token into the pod, and the Anthropic SDK reads it from a file path, so no STS call is needed. Compared with the STS `GetWebIdentityToken` path, it has two fewer AWS configuration steps, but it works only inside a pod. Its underlying mechanism is the same as Workload Identity Federation with Kubernetes.